An infrastructure engineer named Halima has been asked to provision a build server for a bot that will join Zoom meetings and capture audio. Before she orders a machine, she needs to know which operating system, processor type and toolchain will work.

The bot uses the Zoom Meeting SDK for Linux, a C++ library for headless servers (servers with no GUI). The meeting-sdk/linux skill in the partner-built Zoom plugin, found in the anthropics/knowledge-work-plugins GitHub repository, gives its system requirements:

- **OS:** Ubuntu 22+, CentOS 8/9, or Oracle Linux 8
- **Architecture:** x86_64
- **Compiler:** gcc/g++ with C++11 support
- **Build tools:** cmake 3.16+

Halima therefore picks an x86_64 machine running one of those three distributions, and she confirms that its cmake is version 3.16 or newer and that its gcc/g++ supports C++11.